A Slack channel started from another channel can pick up that channel's instructions and environment, but not its model, guest policy, reply mode or on/off state. This inheritance lasts while the originating channel is public and in the same workspace, and during that time it ranks between the new channel and the workspace. The Claude Tag API, which is in beta for Claude Enterprise organizations only, calls the new channel a code channel and the originating one its parent.